`claude-opus-4-7`, the model ID for Claude Opus 4.7, provides a workaround when an LLM gateway with `gateway_api_format: anthropic` answers `GET /v1/models` successfully but can't include any Claude models in the list. If the IT team serves Claude Opus 4.7 under that ID, Claude for Outlook usually sends signed-in users' messages to it, and they work without the model menu and without a log-out. Users who sign in later must type the ID on the "Enter model name" screen, so IT should give it to them.